"Can we move our whole Zoom integration to the query-style interface this quarter?" asks an engineering manager at a logistics firm during a planning meeting.

Two conditions bear on that plan, according to the Zoom GraphQL API (Beta) reference in the partner-built Zoom plugin from Anthropic's knowledge-work-plugins repository. First, the Zoom GraphQL API has beta status and requires signup, which is done at https://beta.zoom.us/key/GRAPHQL. Second, not all Zoom REST endpoints are available in GraphQL yet, a gap that the reference attributes to the beta.

The manager's team therefore signs up at the beta address before using the GraphQL API, then compares the calls it makes today with what GraphQL covers. A call whose REST endpoint has no GraphQL counterpart yet cannot be moved over, so a complete migration depends on that comparison.